**I'm paging through a vault's credentials with the Claude API and figured I'd send `page=2`, then `page=3`. Is that how it works?**

The `page` parameter doesn't take a page number. On the beta List Credentials endpoint, `GET /v1/vaults/{vault_id}/credentials`, `page` is an optional string that holds the `next_page` value from a previous response. For the first page, leave `page` out entirely. Then copy the `next_page` token from that response into the next request:

```bash
curl -G https://api.anthropic.com/v1/vaults/$VAULT_ID/credentials \
    --data-urlencode 'page=page_MjAyNS0wNS0xNFQwMDowMDowMFo=' \
    -H 'anthropic-version: 2026-10-21' \
    -H 'anthropic-beta: managed-agents-2026-04-01' \
    -H "Authorization: Bearer $ANTHROPIC_API_KEY"
```

Repeat with each new token until `next_page` comes back as null, which means no more results remain.